**`review-responses/` in a Cloud Storage bucket that a customer holds**

`review-responses/` holds a customer's responses to Safety Cases, and Anthropic reads them from there. In a customer-held Google Cloud Storage bucket for Enterprise Frontier Safeguards (EFS) on Claude Platform, the folder is under `<organization ID>/<user profile ID>/`. The shorter `<organization ID>/` shown in other EFS guidance doesn't apply. `safeguards-data/slab/` uses the longer path as well, and so does the access that the customer grants reviewers.